AgentCore Runtime and EventBridge Scheduler each have a distinct job in Claude Managed Agents on Amazon Bedrock (beta). Amazon Bedrock AgentCore Runtime executes the agent's built-in tools within the developer's AWS account, and every session receives a container of its own. Amazon EventBridge Scheduler is able to start sessions on a schedule.